**Our pre-registered OAuth connector works in Claude Desktop. I assume the Claude Code CLI just reuses the same redirect?**

It needs two more steps. In the Claude for Government connector wizard, set **Callback port** to the port you registered for Claude Desktop. Then add a `localhost` redirect URI with that same port to the app's registration at your sign-in provider:

```
http://localhost:PORT/callback
```

If you registered Claude Desktop's `http://127.0.0.1:53280/callback`, the port is 53280, so you add `http://localhost:53280/callback`.

One exception applies to **OAuth (pre-registered app)** connectors: a connector that has a tenant ID, as a single-tenant Microsoft Entra app does, is not delivered to the Claude Code command-line tool.